**Q: I made a test bundle for Claude Tag while trying things out in Rust, and now I'd like to clean up. I keep typing `.bundles().delete(` and it won't resolve. Am I missing something?**

You aren't missing anything: that method doesn't exist. The Anthropic Rust SDK manages Claude Tag bundles through the beta resource `client.beta().organization().claude_tag().bundles()`, and it offers four operations: `create`, `retrieve`, `update` and `list`. A bundle itself has no `delete` method there. The `delete` methods that do appear nearby belong to items inside a bundle, namely `bundles().credentials()`, `bundles().domains()` and `bundles().targets()`, and they remove those items rather than the bundle.